Data handling for the tool search tool on `/v1/messages` follows from how it runs. Anthropic operates it as a server-side tool that lets Claude find tools in a catalog. On each call, the tool definitions sent in the request are searched in memory, and nothing is stored once the response has been returned. The tool is eligible for zero data retention, although restrictions apply to Covered Models. It is not eligible for HIPAA.